**Q: My conversations with Claude get long, and someone mentioned compaction in the beta Messages API. What comes back when I use it, and what do I do with the result?**

The setting is `BetaCompactionConfig`. It compacts the whole conversation, and the response is a signed `compaction` block, returned alone. That block summarizes the earlier messages and stands in for them. On a later request, you send the block back as the first thing in `messages`, in place of the messages that it summarizes. Two details matter when you build that later request: the `compaction` block comes first, and the summarized messages are replaced by it instead of being sent alongside it.